"Our people are careful, so why count how often they skip checking?" a senior developer asks when her team proposes tracking unverified acceptance of Claude's incident diagnoses.

The reasoning appears in `eval/replay.md`, the replay evaluation document of Anthropic's On-Call Kit. It states that acceptance without verification is the default human behavior in front of a confident, well-formatted diagnosis. On that view, skipping the check is what a team should expect to happen.

The kit's response is the rubber-stamp fraction: the share of the week's diagnoses that a human acted on with no evidence link clicked, no pushback, and no independent check noted in-thread. The document calls this number "the only early warning that the team has stopped cross-examining." The developer's team can follow its trend in the weekly handoff, where it sits next to false pages.